A travel-planning bot runs a fare search that takes minutes. The process gets a shutdown signal at a moment when Claude's last stored response asked to pause until the fares arrive. The developer writes a failure notice for the search and isn't sure about the pending pause request.

With async tools on the Claude Messages API, that request is a call to the wait tool, which Claude calls when it has nothing else to do or say until a result arrives. An application holds it by leaving it unanswered. When ending a call early, if the last response in `messages` has a `tool_use` block with no result, such as a held wait call, the application answers it in the same message as the `failed` result. The recommended answer to a wait call is `A result arrived.` The bot's closing message therefore has two results: one for `wait`, and the `failed` one for the search.